**How to launch a first Claude Managed Agents run**

These steps follow Anthropic's launch-your-agent skill. They assume `.env` holds `ANTHROPIC_API_KEY` and that an agent already exists as `$AGENT_ID`.

```bash
set -a; source .env; set +a
BASE=https://api.anthropic.com/v1
H=(-H "x-api-key: $ANTHROPIC_API_KEY" -H "anthropic-version: 2023-06-01" \
   -H "anthropic-beta: managed-agents-2026-04-01" -H "content-type: application/json")
```

**1. Create an environment.** Environments are unversioned and can be reused, so later runs can share this one. The curl equivalent is `POST /v1/environments`.

```bash
ant beta:environments create --name "<name>-env" --config '{type: cloud, networking: {type: unrestricted}}'
```

**2. Create a session.** A session is one run; its sandbox is provisioned now, and the agent starts working on the first event. An agent ID passed as a string resolves to the latest version.

```bash
ant beta:sessions create --agent "$AGENT_ID" --environment-id "$ENV_ID" --title "first run"
```

**3. Open the event stream first.** The SSE stream delivers only events that occur after it opens, and `-N` stops curl from buffering.

```bash
curl -sS -N --fail-with-body "$BASE/sessions/$SESSION_ID/events/stream" "${H[@]}" -H "accept: text/event-stream"
```

**4. Send the kickoff.** The skill's default is a `user.define_outcome` event. It carries the task, a rubric that defines done, and a retry budget, `max_iterations`, which defaults to 3 and tops out at 20. The agent starts immediately.

```bash
EVT=$(jq -n --rawfile task first_prompt.txt --rawfile rubric outcome.md \
  '{type:"user.define_outcome", description:$task,
    rubric:{type:"text", content:$rubric}, max_iterations:3}')
curl -sS --fail-with-body "$BASE/sessions/$SESSION_ID/events" "${H[@]}" -d "{\"events\":[$EVT]}"
```

**5. Wait.** The skill describes runs of 8–10+ minutes as normal. When polling instead of streaming, parse session responses with Python, because the embedded system prompt breaks jq. Check that the first poll parses in the foreground before moving the loop to the background, since a poller that fails silently looks like a run still going.